`~/.config/zoomus.conf` is the file that the Zoom plugin's Linux transcription bot guide says to create when a Zoom Meeting SDK bot running in Docker subscribes to audio successfully but receives no audio callbacks. It needs a `[General]` section containing `system.audio.type=default`:

```bash
mkdir -p ~/.config
echo "[General]\nsystem.audio.type=default" > ~/.config/zoomus.conf
```

The guide also says to set up PulseAudio so that the bot has audio access in Docker or other headless environments.